ZDR, short for Zero Data Retention, is not available for Agent Skills on Claude Platform. Skills are organized folders of instructions, scripts, and resources that extend Claude's capabilities through the Claude API, and the feature is not ZDR-eligible. A ZDR arrangement therefore does not cover them. Anthropic retains Skill definitions, along with the execution data produced when Skills run, according to its standard data retention policy.